A continue request extends an existing message thread (beta, Messages API), the short-lived server copy of a conversation. Written by hand in Python, it puts only the messages since the previous response in `messages`, names that response's `id` in `previous_message_id`, and omits `system` and `tools`. Below, `previous_id` is the saved `id` and `new_messages` is this turn's input.

```python
reply = client.beta.messages.create(
    model="claude-opus-5-6", max_tokens=16000, cache_control={"type": "ephemeral"},
    messages=new_messages,
    thread={"type": "continue", "previous_message_id": previous_id},
    betas=["message-threads-2026-08-12"],
)
```